Legacy Model Context Protocol (MCP) clients (`2025-11-25` and earlier) lack a way to fall forward to a newer protocol, which can leave a server's error message as the one clue their users ever see. For that reason, revision `2026-07-28` says a server limited to modern versions (per-request metadata, `2026-07-28` and later) SHOULD state its supported versions in the error. The recommendation holds on every transport and for any error answering `initialize`.